# Code review: "Tidy up security tooling"

This pull request touches a repository where the Claude Code security-guidance plugin, which reviews Claude's code changes for vulnerabilities during a session, is enabled for the whole team.

```text
Changes
1. Add .claude/claude-security-guidance.local.md (my notes for the reviewer)
2. Remove security-guidance from .claude/settings.json (I don't want it running)
3. Delete the dependency scanner CI job (the plugin handles security)
```

**Comment on change 1.** The `.local.md` file is the project-local scope, meant for personal overrides, and it belongs in `.gitignore`. Rules for the team go in `.claude/claude-security-guidance.md`, which is checked in. Rules you want in all projects on your machine go in `~/.claude/claude-security-guidance.md`. The plugin checks these three places no matter how it was enabled, and it uses the same ones for `security-patterns.yaml`.

**Comment on change 2.** Taking the plugin out of the shared settings file uninstalls it for everyone. Please revert this. Uninstall from `/plugin` instead: because the project enabled the plugin, that writes an override to your `.claude/settings.local.json` and leaves teammates as they were. The dialog also offers the remove-for-everyone option, so pick carefully. Environment variables are another route. `SECURITY_GUIDANCE_DISABLE=1` turns the entire plugin off with no uninstall, and `ENABLE_CODE_SECURITY_REVIEW=0` stops all the model-backed reviews in one step.

**Comment on change 3.** Blocking. The plugin is the earliest layer: it catches common vulnerabilities while Claude's code is still in the editor so that they get fixed in that session. It is no guarantee and no substitute for later checks. Supply-chain checks, language-specific rules and policy enforcement come from dependency scanners and static analysis in CI, and the plugin does not attempt them. Keep the job.